**Which part of the AI Fluency Framework covers checking what the AI gives back?**

That is Discernment, the competency of evaluating AI outputs and behaviors. The definition covers both what an AI system produces and how it behaves. According to Claude Academy's "AI Fluency: Framework and Foundations" course, Discernment requires thoughtful and critical evaluation of outputs so that you can work within the system's constraints.

Among the framework's four core competencies, known as the 4Ds, it sits beside Delegation (deciding what to do with AI versus independently), Description (communicating effectively with AI), and Diligence (keeping the collaboration responsible).